**Q: Checking my reading of Anthropic's clinical-trial-protocol skill: the IRB deadline isn't a fixed number, it defers to each IRB's own rules?**

Correct. The clinical-trial-protocol skill in the anthropics/healthcare repository sets the timeframe for reporting to the institutional review board (IRB) as "Per IRB requirements" and gives 5-10 calendar days only as the typical window for serious adverse events (SAEs) that are both unexpected and related. Reports go through the IRB submission portal or by email.

Three kinds of event are listed as reportable to the IRB: unexpected and related SAEs, deaths, and protocol deviations that involve increased risk. Beyond those, all SAEs are summarized in the annual continuing review. A protocol from the skill is preliminary and is not an IRB determination or approval.